OperationOutcome is the FHIR R4 resource used for all error responses, according to the resource examples reference of the `fhir-developer` skill in Anthropic's Claude for Healthcare plugin. It holds an `issue` array, and each entry has a `severity`, a `code` and a `diagnostics` message. The skill's sample reports a missing resource with severity `error` and code `not-found`:

```json
{
  "resourceType": "OperationOutcome",
  "issue": [{
    "severity": "error",
    "code": "not-found",
    "diagnostics": "Patient/999 not found"
  }]
}
```